**Won't memories disappear when each sandbox is torn down?**

*We give every self-hosted Claude Managed Agents session a fresh sandbox. My instinct says to map the memory folders out to the host disk so they survive.*

That mapping isn't needed. The lasting copy of every memory lives in the memory store itself. Your worker downloads the store into the sandbox and syncs the agent's changes back, so the files inside the sandbox aren't what has to survive. In this sandbox-per-session pattern, you can leave out any bind mount of memory directories to the host. What the sandbox image does need is a `/mnt/memory` directory that is writable. Leave the per-store directories beneath it for the worker to create. Memory stores in self-hosted sandboxes are in beta.